**Go/no-go review for an upgrade from 0.17.0 or earlier**

Three settings can keep a new release of self-hosted Claude Managed Agents from starting when you upgrade from 0.17.0 or earlier. Answer each question while the old release still runs.

**Does any `issuer_url` start with `http://`?** If so, no-go, unless it belongs to the quickstart's mock sign-in provider, which is exempt. The identity provider has to move to HTTPS. During that move, the provider, the issuer entry's `name` and every caller's subject must stay the same. The subject is the ID that `subject_claim` selects, and the server records a resource's owner as that subject plus the entry's `name`. Changing the provider, the `name` or the subjects can lock callers out of their own resources or let them take over someone else's.

**Is the server API key still `<pick-a-strong-server-api-key>`?** If so, no-go. The sample value is publicly known. Replace it on the running release while no session is running. Stop clients and your own workers, wait for sandboxes to save their memory store files, and generate a key with `openssl rand -hex 32`. Set it as `CMA_SERVER__API_KEY`, save the logs, restart the server, give the key to clients, and start clients and workers again. A client left on the sample key gets a `401` error after the restart.

**Does a provider use one `issuer_url` for all its customers?** Google and GitHub Actions do. Outsiders can get valid tokens from such a provider, and only your `roles` entries keep them out. Change the issuer entry to follow the rules for providers that other organizations share. The new release refuses some unsafe `roles` entries but misses others, so a clean start doesn't settle this question.